Claude's plugin auto-connect, a beta that connects members to plugins when they log in, is turned on in two parts. First, an admin opens a connector in Organization settings > Connectors, chooses Set up next to Managed authorization, and picks Claude-issued. Second, someone who runs the connected app adds the organization's issuer URL as a trusted issuer. Anthropic published these steps in the Claude changelog on November 3, 2026.